**A long tool list where most tools sit idle**

Many Claude API applications declare a large set of tools and call only a handful regularly, yet every schema adds input tokens to each request. The first thing to check is the total: beyond about 10K tokens of schemas, which is common with MCP servers, loading definitions on demand saves money, while below that mark the extra search step costs without paying back. On-demand loading comes from marking the seldom-used tools with `defer_loading` and enabling tool search. A smaller prefix is not automatically a cheaper task, so validate the change against an eval.